A help desk technician watches a colleague chat with Claude, refreshes the team's homemade usage dashboard, and sees nothing new. He files a bug against the dashboard.

The dashboard reads the Claude for Government Analytics API (beta), whose figures are one to two hours behind. Each response carries `data_refreshed_at`, the time the figures run up to. A request sent at 15:30 UTC, for example, returns usage up to 14:00.

The dashboard can handle this with three checks. When a row's `ending_at` is later than `data_refreshed_at`, the row covers only part of its period, so it should be read again later. When `data_refreshed_at` is `null`, no usage in the range is available yet. A missing row counts as zero only if its period ends at or before `data_refreshed_at`.